When an agent rebuilds its message history between tool calls, it can be tempting to filter out content blocks that contain no text. In tool-use loops on Claude Sonnet 5.6 with the Messages API, one kind of block is exempt from such cleanup. It must be neither trimmed nor rewritten, and it must be returned exactly as received even when it looks blank. That kind is the `thinking` block, each of which is passed back in the following request.